For a team to work together in one tracker that Claude built, whatever people type in has to be there on the next visit. On a paid plan, telling Claude what the page should keep makes that happen, and the information survives later changes Claude makes to the page. Storage is capped per artifact, with the limit given in the Help Center. In a custom artifact, the information kept this way is called saved entries.